Sessions are the link through which removing a project in claude.ai's new projects experience can reach chats. After a classic (chat-bundling) project is upgraded, most of the owner's cloud sessions belong to the new project, so chats that continue in them can have their sessions deleted. Separately, a chat that the project's owner opened from a Cowork session is exposed if that session is removed: it can stop accepting messages, and nobody should count on it surviving. Both effects come from Delete project in the Compliance API for Claude Enterprise, whose response names none of these chats.